`fine-grained-tool-streaming-2025-05-14` is a beta header that the Claude API rejects with an `invalid_request_error` when it is used with client toolsets, meaning `computer_toolset_20260801` or `browser_toolset_20260801`. Streaming itself still works with these toolsets. When you stream, the `input` of each member (one of the Anthropic-defined tools in the set) arrives as one complete `input_json_delta`.